**Protected communication or assertion of rights**

Some demand letters are settlement communications that should be protected, and others are assertions of rights that should not be. Sorting a letter into one group or the other calls for research into the forum's rules: FRE 408 for a federal forum, the state's equivalent otherwise. Claude is directed to do this research and make the determination before drafting, as part of the strategic questions in `/demand-intake`, the demand-letter intake skill of the litigation-legal plugin in Anthropic's claude-for-legal repository.